**Mixing thin and double lines on a mod's box**

A terminal border can combine thin and double lines when a Claude Code mod, a plugin whose `ui.render` hook returns element trees, draws a `Box`. For doubled top and bottom edges with thin sides (`╒══╕`), set `borderStyle` to `'doubleSingle'`. For doubled sides with a thin top and bottom (`╓──╖`), use `'singleDouble'`. In both names, the first word matches the top and bottom and the second word matches the sides.

```js
borderStyle: 'doubleSingle'
```